**Recomputing the signature on a Zoom webhook**

To tell whether a webhook request really came from Zoom, the receiver recomputes the signature and compares it with the one that was sent. It joins `v0`, the timestamp from the `x-zm-request-timestamp` header and the request body with colons, hashes that message with HMAC-SHA256 under the webhook secret token, and puts `v0=` before the hex digest:

```javascript
const message = `v0:${timestamp}:${body}`;
const hash = crypto
  .createHmac('sha256', WEBHOOK_SECRET_TOKEN)
  .update(message)
  .digest('hex');

const expectedSignature = `v0=${hash}`;

return signature === expectedSignature;
```

Here `signature` is the value of the `x-zm-signature` header. These lines come from `verifyWebhook(req)` in the partner-built Zoom plugin for Claude.